A solo developer making a chess-coaching app calls Claude through the SDK and has started sketching a custom loop with timers. The goal is to survive moments when the retry after a refusal can't get its discount checked.

That loop is unnecessary for this status. The app uses fallback credit, a beta on Claude Platform (`fallback-credit-2026-07-01`) in which a refusal's token lets a retry on another model skip paying to cache the conversation twice. When the token can't be checked at the moment, the API returns a 529 `overloaded_error`:

```text
fallback_credit_token: redemption temporarily unavailable
```

The SDK retries the 529 status on the developer's behalf, which covers this error. If the error still reaches the app's code, send the same request with the same token within the 5 minutes. The 400 token errors are a separate matter, and each has its own fix.